Release day is close for a museum's ticketing Model Context Protocol (MCP) server, and Beatriz, an Owner of the museum's GitHub organization, needs it published under the organization's name. The usual browser sign-in gives her only her personal namespace.

The official MCP Registry (currently in preview) offers two paths that can prove her organization role, which the interactive device flow of `mcp-publisher login github` cannot currently do. The first is GitHub Actions, which publishes via OIDC and is unaffected by that limitation. The second is a GitHub Personal Access Token (PAT) passed to the `mcp-publisher` CLI:

```bash
mcp-publisher login github --token <YOUR_TOKEN>
```

The token must be able to read her role: a classic PAT needs the `read:org` scope, and a fine-grained PAT needs Organization permissions → Members → Read-only. Either path lets her publish under `io.github.<orgname>/*`.